# Briefing: AI adoption in financial services, as reported in Anthropic's guide

**Subject.** The foreword of Anthropic's guide "Claude for the financial industry" opens with the claim that AI is rapidly transforming financial services. It names three pressures on executives (margins, talent and regulation) and says that these executives are embracing AI technology to get faster, better answers.

**Evidence cited.** The adoption figures in the foreword come from a 2026 NVIDIA survey, which found the following:

- 61% of financial services firms were using or assessing generative AI.
- 89% reported that AI had increased revenue while lowering costs.
- 42% of firms were using or assessing agentic AI.
- More than half of them (56%) cited knowledge management and retrieval as their top overall use cases for AI agents.

The 61% and 42% figures both count firms that were "using or assessing" the technology, so each includes firms that were still evaluating it alongside firms that had put it to use.

**Key term.** Anthropic defines agentic AI as "systems that act on the work, not just answer questions about it."

**Anthropic's reading.** The foreword places agentic AI in a longer pattern. In trading, underwriting, lending and advising, it says, the financial industry has historically moved fast to adopt any technology that offers an edge in research and productivity. Anthropic's position is that agentic AI is the technology offering that edge today.